On every turn, the agent in the ACME Mobile storefront reads account context covering upgrade eligibility, trade-in and the bill, and that context arrives through `get_account_context`. The service facts that `present_disclosure` shows are supplied by `get_disclosure`. Both come from the fixture-backed `StorefrontBackend` of the telecom example in anthropics/commerce-agents, which lives in `api/mock_telecom.py` under the name `MockTelecom`.